Halfway through drafting an Azure script, the author of a seed-catalog writing tool on Claude Platform wonders whether his Anthropic organization is ready to use a key his company creates. He had planned to point the key at the workspace the tool has always used.

Setup of customer-managed encryption keys (CMEK) with Azure Key Vault can't begin until three things are true of the organization: CMEK is turned on for it, the Compliance API is on, and Anthropic has approved it for Access Transparency. On Claude Platform, there is also a workspace requirement: the workspace must retain data. A new workspace is the better choice, because data already stored in a workspace stays under Anthropic's key. He should confirm the three organization conditions, then create a fresh data-retaining workspace for the catalog tool.